A multi-agent system may need to call every registered agent in a fixed, deterministic way, or it may need to pick agents on the fly according to what a task requires. Anthropic's "Building Effective AI Agents" guide describes one pattern that accommodates both. Its agents work without passing results among themselves, although any one of them might bring in further agents through an orchestration approach of its own. The guide names this the concurrent orchestration pattern, used in parallel workflows.